# Incident Review: A Batch Job That Quit Before the Answer

**System.** A scheduled Python job sends one request to a Claude Managed Agents session (beta, header `managed-agents-2026-04-01`) with dynamic workflows turned on. The agent starts workflow runs, which are background executions of programs that it writes to coordinate many agents. This review describes an illustrative failure.

**What happened.** A run ended, and the job then saw `session.status_idle` with stop reason `retries_exhausted`. Its loop exited here:

```python
case "session.status_idle":
    stop_reason = event.stop_reason
    match stop_reason.type:
        case "end_turn":
            if not open_runs:
                break
        case "requires_action":
            pass
        case _:
            print(f"Session idle: {stop_reason.type}")
            break
```

The session went `running` again afterward and produced the answer, but nothing was listening.

**Cause.** The first two cases are sound: `open_runs` holds the runs that haven't ended, so the loop stops on `end_turn` only with none open, and it keeps reading on `requires_action`. The catch-all case treats `budget_reached`, `refusal` and `retries_exhausted` alike, although each needs handling in the application's own code.

`retries_exhausted` reports that the agent's turn failed on an error. Either retries ran out, or the error can't be retried, as with a billing failure. It doesn't show that runs are over, because one might still be running. When a run has ended and its result is unread, the server opens a new turn without client input.

**Fixes.**

1. After `retries_exhausted`, watch for the session to return to `running`, and wait for the next idle when it does.
2. When the session stays idle, read the preceding `session.error` and correct the cause. Then send a `user.message`, or read each run's `result` directly.
3. Keep updating `open_runs` during the new turn, since reading a result can lead the agent to start another run.